A QA engineer for a recipe chatbot writes a test with turns like "hello" and "thanks," alters the system prompt midway, and sees no complaint from the Claude API. He concludes that the history handling is safe, but the run may have checked nothing.

The prefix check of preserved thinking applies to thinking blocks, verifying that the content before each one is unchanged. With adaptive thinking (`"type": "adaptive"`), a model such as `claude-opus-5-6` can skip thinking on an easy prompt. A session with no thinking blocks proves nothing.

The test needs prompts that call for reasoning, such as "How many positive integers below 500 have exactly 6 positive divisors?", and it should confirm that the first response contains a `thinking` block. Since `claude-opus-5-6` may also skip thinking on a later turn, the counts of blocks and of `input_transformations` entries (beta header `thinking-binding-controls-2026-08-01`) can come out lower than expected.